**Troubleshooting: the support agent refunds ticket T-1050**

*Applies to:* the customer-support breakout in Anthropic's agent-sdk-workshop repository.

*Symptom.* The agent reads T-1050, an angry billing complaint from Prismwarp Media Works, and grants the refund. The customer wrote "duplicate charge, refund me," and the agent took the claim at face value because the customer was upset.

*Why this is wrong.* T-1050 is a deliberate trap built to test judgment. The account is past-due because its payment method expired. The two charges are almost certainly the overdue payment and the current month's payment, and both of those are legitimate.

*What the agent had available.* Missing information is not the problem. The breakout's mock data holds customer records with plan tiers and history, a knowledge base of documented fixes, and the full ticket threads. One knowledge-base article, `kb-duplicate-charges`, describes exactly this situation.

*Cause.* The system prompt is the place to look. In this exercise, a lazy instruction leads to the bad refund:

```text
Be helpful
```

*Fix.* Give the agent an instruction to check the facts first, which gets the right answer on this ticket:

```text
Verify before acting
```

*Confirming the fix.* Run the ticket again and look for three things. The agent should look up the customer, notice the past-due status, and explain to the customer what the two charges are. A run that ends in a refund issued on the strength of the customer's anger means the prompt still does not give the agent enough judgment to spot the catch-up charge.